Why might network transfer appear on a cloud bill for a bucket that Anthropic uses? Anthropic's reads and writes originate in Anthropic's own regions, and that can influence transfer costs. The same provider bill also covers stored data, read and write activity, and operations on keys. Those provider charges are what a customer on Claude Platform on AWS pays to run Enterprise Frontier Safeguards (in beta); Anthropic adds no fee for the feature itself.